The SDK tool runner does not close a browser or computer toolset, ever. This applies to the beta toolsets in Anthropic's Python and TypeScript SDKs, where the runner runs the agentic loop and a driver operates the browser or desktop. Two things follow. A single driver instance stays usable after a run ends, so it can serve several runs. Closing that instance once you're finished is left to your code.